The platform team at a logistics firm created a repository called `route-planner`, and their lead, Oskar, wants Claude to watch its pull requests. While setting up PR Steward, the Claude feature that works on GitHub pull requests, he clicks **Add** on the **Claude Ship** page (https://claude.ai/admin-settings/claude-ship). The list of repositories appears, and `route-planner` isn't in it.

A missing repository is fixed through the Claude GitHub App. Oskar follows three steps:

1. Go to **Organization settings > Git providers** at https://claude.ai/admin-settings/source-control.
2. Install the Claude GitHub App (https://github.com/apps/claude) on the firm's GitHub organization.
3. Include `route-planner` as one of the app's repositories.

The third step is part of the fix: besides installing the app on the GitHub organization, Oskar has to include the repository that he wants to add.